**How do subagents return results in Anthropic's orchestration mode example, and where does bash run?**

*I assumed each one writes a prose summary and that shell commands execute on Anthropic's side.*

Both assumptions are off. In this Claude API example, where the main model fans tasks out to parallel subagents through a Workflow tool, the subagents are given a tool named `report_findings`. Its purpose is to have their results arrive as structured JSON, not as free-form prose.

For shell access, the example uses `bash_20250124`. Anthropic defines that tool, but the example runs it locally. The Python file sets a 60-second timeout for it with `BASH_TIMEOUT_SECONDS = 60`.